A father who collects his children from school at three has found a cashier opening and has two questions: do the hours fit, and can he apply right from his chat with Claude? The Snagajob plugin for Claude answers the first inside the conversation. It shows job details, pay, hours, shift information and employer details, so he can hold the schedule up against the school pickup and see what the role pays before he commits. The application is a separate step that happens outside the chat. When he is ready, he heads to Snagajob itself and applies there. The plugin's Claude marketplace listing describes that move as "Jump to Snagajob to apply in seconds."